The `cold-start-interview` skill of the legal-builder-hub plugin (anthropics/claude-for-legal) names three settings as the ones most commonly tweaked later. They are the watched registries, where sources are added or dropped; the update preference, which is notify vs. manual; and the scope of the practice profile, such as adding an industry or a second practice type as work shifts. The skill adds that if recommendations feel off, the profile is usually the fix.